Keeping one brand voice across different authors and content types, and backing content claims with relevant statistics and facts, are two marketing jobs that Anthropic's case study shows Claude handling. It labels the first brand voice adaptation and the second research and fact-checking. Both are ways that Copy.ai, a go-to-market AI platform that had incorporated the Claude 3 models, puts Claude to use.